**How many contacts can one contact-actions run in Common Room take?**

The limit depends on the audience type, and a run takes exactly one type. Named contacts are limited to 1–50; Claude finds their contact IDs with commonroom_list_objects, and anyone not yet in Common Room must first be saved with commonroom_create_object. A segment, filter or signal can hold up to 1,000 contacts. For that type Claude builds a contact filter and checks field names and values with commonroom_get_catalog, because the skill says never to guess them. Champions who changed jobs are a special case: they come from the moves the seller approved in the plugin's watchlist skill and are passed as named contacts.